**Where the pricing logic lives when Claude uses a tool**

A team that already prices policies through a database or an HTTP service keeps that logic in its own application after adding Claude to its support chat. Nothing is calculated by the tool description sent to the Claude API. Claude specifies argument values, for example a vehicle's make and mileage, and the application receives them as a signal to run its code. The object that makes this signal possible, without doing any of the calculation itself, is the client-side tool definition.